"Command not found" is what a Go developer sees after building the Claude API's command-line tool from source for her chess-lesson site. The build finished without complaint, yet her shell cannot locate the program.

She installed the `ant` CLI with `go install`, a route that requires Go 1.26.11 or later:

```bash
go install github.com/anthropics/anthropic-cli/v2/cmd/ant@latest
```

That command places the binary in `$(go env GOPATH)/bin`. The directory has to be on her `PATH`, the list of directories a shell searches for commands, and in her setup it is missing. Adding it solves the problem:

```bash
export PATH="$PATH:$(go env GOPATH)/bin"
```

Developers whose `PATH` already includes that directory can skip the export. With the directory in place, `ant --version` confirms that the shell finds the binary, and she can go on to call the Claude API from the terminal.